**Which data fixes an overnight run may apply**

An overnight run is limited to fixes that a user has already approved, and an attended run follows the same limit. For instance, `451` is matched to `00451` under a leading-zeros rule only if that rule is on the list. The list grows by one row per rule whenever the user agrees to a fix, and it is not among the onboarding questions. Claude for Manufacturing calls these rules approved normalizations, and its `data-consolidate` skill is the one that writes them.